A warehouse-inventory assistant calls Claude through Amazon Bedrock. Its developer also holds a reporting credential for the company's Claude organization and plans to use those reports to find out why the assistant is expensive.

He shouldn't assume the reports include that traffic. The documentation page for the Usage and Cost Analytics API doesn't list traffic from Amazon Bedrock, Vertex AI or Microsoft Foundry. The first step is to find out whether the assistant's calls show up in an organization whose usage reports he has a credential for.

If they don't, two other data sources remain. One is the `usage` objects that the application has logged, which hold its token counts. The other is the cloud platform's own billing view. The same approach applies to code that targets Vertex AI or Microsoft Foundry.